**Q: We're a tiny shop with no Apollo account. Does that stop the lead-finder skill in Anthropic's Small Business plugin from building us a prospect list?**

It shouldn't. Apollo is a data provider that can be connected to the plugin, and the lead-finder skill tells Claude not to treat its absence as a blocker. The skill's gotchas file marks this reply as bad:

```
"I need Apollo connected to build a prospect list."
```

The skill's reasoning is that most owners in this segment have no data provider connected and never will. A skill that stalls without one would not work for the majority of its audience. Claude is instead told to carry on and build the list from public sources.